The Legal Builder Hub cold-start interview (anthropics/claude-for-legal) recommends a starter pack of skills according to profile. Privacy counsel get the privacy-legal plugin plus any community DPA/PIA skills. Product counsel get the product-legal plugin plus community marketing-review skills. Solo lawyers and small teams get everything lightweight, with triage skills favored over full review skills. Builders get the raw registries and the skills-qa framework, since they will build and validate their own.